**Q: I typo'd the mode as `mentions_only`. Will Claude Tag ignore it or fall back to a default?**

Neither. The Claude Tag API (beta, Claude Enterprise only) returns `400` for an unknown `type`, and does the same when `reply_mode` is a plain string or an object with no `type`. This applies whether the request targets a channel or a workspace. For a channel, the correct JSON is:

```json
{"settings": {"reply_mode": {"type": "mention_only"}}}
```

The other known types are `automatic`, `always_awake` and `thread`. Don't look for an `error_code` on the refusal, because a `400` for a refused reply mode has none, with one exception: if the request also set the channel up, the code is `slack_channel_set_up_settings_refused`.